`GET /v1/organizations/spend_limit_increase_requests` lists spend limit increase requests, which members create by clicking **Request more usage** in claude.ai. Results come most recent first. The endpoint filters by `status[]` (`pending`, `approved`, `denied`) and by `actor_ids[]`. It is part of the Spend Limits API, available to Claude Enterprise organizations only, and needs an Enterprise Admin API key with `read:spend_limits`. The Python SDK beta call:

```python
client = anthropic.Anthropic()

increase_requests = client.beta.organization.spend_limits.increase_requests.list(
    status=["pending"], limit=50
)

for increase_request in increase_requests:
    print(f"{increase_request.id}: {increase_request.status}")
```